The plugin-structure skill of the plugin-dev toolkit manages context through progressive disclosure, meaning its content is split into layers and the deeper ones are loaded only as the task needs them. SKILL.md holds about 1,600 words of core concepts and workflows. The references hold about 6,000 words of detailed field references and patterns, and the examples hold about 8,000 words of complete working examples.